**Getting consistent behavior from Claude across a project's chats**

When every chat in a project should follow the same rules about how Claude responds, write those rules once as project instructions. The steps are to click "Set project instructions," enter the guidance, and confirm with "Save instructions." The project's name and description can't do this job, since Claude has no access to them; project instructions are what Claude applies to all chats in the project.